The `created_at` query object on `GET /v1/compliance/apps/sessions/local`, the Claude Compliance API endpoint that lists local sessions, filters by the time of a session's first inference call. It has four optional parameters. `gt` keeps sessions strictly after the given time, and `gte` keeps those at or after it. `lt` keeps sessions strictly before the given time, and `lte` keeps those at or before it. Every value is an RFC 3339 timestamp that must include a UTC offset.